About 1,400 to 1,800 tokens including thinking, of which the text is typically 400 to 700 tokens, is what one consultation with a higher-intelligence model tends to generate in this Claude API pattern. Keeping the stronger model's contribution that small saves money because a cheaper executor model writes the complete final output and is billed at its own lower rate. The feature that pairs the two models this way is the advisor tool (type `advisor_20260301`), which is in beta.